**Briefing: reads, writes and approvals in growth-pulse**

The growth-pulse skill in Anthropic's Small Business plugin handles reading data differently from sending anything outward.

**Reading needs no further permission.** The skill instructs Claude not to ask before pulling data, because invoking the skill was already the request. It also bars manufactured urgency in the report, which should read as steady when growth is steady.

**Posting to Slack needs a yes.** After presenting the pulse, Claude makes one offer to save it as a file or post it to Slack. The skill classes a Slack post as an outward write and treats the offer as the approval gate, so only an explicit yes triggers the post. A refusal or silence ends the matter, with no second ask.

**Notion and Canva deliveries follow set rules.** For an owner whose stored output preference is notion, the pulse becomes a Notion page created via the connector at a named destination, never overwriting. A canva preference produces a Canva Doc through the Canva connector, as a new design on each run, named with the date, with tables converted to lists. Preferences of docx or md produce a DOCX or markdown file with the same content. Where Notion or Canva is not connected, Claude falls back to the visual artifact, an HTML page, and says that the missing connection is the reason.

**New tools inherit the same gates.** The skill describes its named connectors as "the tested paths, not a wall." When the owner wants a tool that is unlisted or not connected, Claude offers `build-connector`. That skill checks the connector directory first, connects through Zapier otherwise, and never hand-builds against a raw API. Once connected, the tool joins growth-pulse as an optional connector under the same approval gates.